**`response.content[0].id` isn't reliable now that thinking is on. What's the clean Python way to build tool results?**

Filter by block type instead of indexing. A thinking-enabled Claude API response may include `thinking` blocks, or none under adaptive thinking, so positions vary. With the Anthropic Python SDK, a list comprehension keeps the `tool_use` blocks of `response` and makes one `tool_result` for each, linked through `tool_use_id`:

```python
tool_results = [
    {
        "type": "tool_result",
        "tool_use_id": block.id,
        "content": "Current temperature: 72°F",
    }
    for block in response.content
    if block.type == "tool_use"
]
```

Send `tool_results` as the `content` of a `user` message. That message follows `{"role": "assistant", "content": response.content}`, which must be passed back unchanged so that any `thinking` blocks are preserved.